Lucía runs a weekly study group for junior developers at a community college. She wants to spend one meeting on each part of a course about letting Claude work with tools, and she needs the topics in sequence to fill in her calendar.

Anthropic's tool use course, in the `tool_use` folder of the anthropics/courses GitHub repository, has six lessons, so it fits six meetings. Its table of contents gives them in this order:

1. "Tool use overview"
2. "Your first simple tool"
3. "Forcing JSON with tool use"
4. "The complete tool use workflow"
5. "Tool choice"
6. "Building a chatbot with multiple tools"

Lucía keeps this sequence, because Anthropic recommends starting with the overview and says each lesson builds on key concepts from earlier ones. Her group opens with "Tool use overview" and finishes in week six with the lesson on a chatbot that has multiple tools.